A single `console.log` call is enough to corrupt the JSON-RPC stream of a local Model Context Protocol (MCP) server running over stdio, since responses travel on stdout and requests arrive on stdin. Logging therefore belongs on `console.error`, which writes to stderr and leaves the protocol channel alone. In the MCP TypeScript SDK v2, the function that runs this stdin/stdout loop for a server factory such as `createServer` is `serveStdio`, imported from `@modelcontextprotocol/server/stdio`.

```typescript
serveStdio(createServer);
console.error("example-mcp-server running on stdio"); // stderr: stdout carries the protocol
```